**Q: Am I right that StockPilot's reorder-policy skill doesn't call for a forecast on every reorder?**

Yes. In Anthropic's StockPilot workshop (`anthropics/cwc-workshops`), the reorder-policy skill takes `forecast_qty`, `confidence` and `flags` from the forecasting skill only if the task looks forward more than 14 days or mentions a promo or season.

Forecasting is one of three other skills that reorder-policy draws on. The `lead_time_days` value comes from the chosen supplier, and for that choice the skill points to the supplier-selection skill. Escalations, which reorder-policy calls for when a forecast's confidence is below 0.6, are written with the notify-templates skill.